A deputy general counsel has a pile of helpful emails, a few damaging ones and one fact that decides the dispute. He is unsure in what order to raise them with the witness.

The `/deposition-prep` skill, in the litigation-legal plugin of Anthropic's claude-for-legal repository, gives its outline five numbered sections in this order:

- I. Background
- II. a good-fact topic
- III. a bad-fact topic
- IV. impeachment material, meaning prior statements or documents that contradict the witness
- V. the pivot fact sequence, aimed at the fact the case turns on

The order follows the skill's reasoning: background goes first to lock in uncontroversial facts before the witness is defensive, and good facts are locked in before any confrontation. Three supporting parts follow the numbered sections: an exhibit list, a marker discipline section describing the inline flags, and notes for the attorney.